Three different Claude models write slogans for a food-truck marketing tool, and one config line sends the sampling parameter `top_p` as 0.9 to all of them. Some calls succeed and others return a 400 error. The tool uses Claude API version `2023-06-01`, where the accepted values depend on the model and on thinking:

| Models | `top_p` |
| --- | --- |
| Claude Opus 4.6, Sonnet 4.6, Opus 4.5, Haiku 4.5, without thinking | 0–1 |
| The same four, with thinking | 0.95–1 |
| Claude 4.7 and later models, Claude Mythos Preview | Only 0.99 |

A value of 0.9 therefore passes only in the first row. Raising it to 1 isn't a universal fix: Claude 4.7 and later models reject 1, although the field's description allows 0.99 or more. The only value valid in all three rows is 0.99, provided the request carries no `temperature`.